The ap-processor skill in Anthropic's small-business plugin separates coding a recurring bill from approving it. Its coding rules say that recurring vendors such as rent, insurance and the phone bill code themselves reliably and should be coded that way. They do not, however, approve themselves for payment. In the skill's words, "Recurrence is evidence about the account code, not consent to spend."